**Sort order of List External Keys in the Claude API**

The beta List External Keys endpoint of the Claude API, `GET /v1/organizations/external_keys`, sorts the external key configs that it returns by creation time, with the newest first. The config that the organization created most recently therefore appears at the start of the `data` array on the first page. Older configs follow it, and they continue onto later pages fetched with the `next_page` cursor.